"What goes in, and what comes out?" asks a student who is wrapping Claude in a small service class for a houseplant care reminder app. She wants to write her method signatures before any logic.

The Anthropic C# SDK answers with one rule. Each request to the Claude API is an instance of a `Params` class, handed to the client method that corresponds to it. The response comes back already deserialized into an instance of a C# class. For sending a message, `client.Messages.Create` takes a `MessageCreateParams` and returns `Task<Message>`, so awaiting the call gives a `Message`.

```csharp
using Anthropic;
using Anthropic.Models.Messages;

AnthropicClient client = new();

MessageCreateParams parameters = new()
{
    MaxTokens = 1024,
    Messages = [new UserMessageParam { Content = "How often should I water a fern?" }],
    Model = Model.ClaudeOpus5_6,
};

Message message = await client.Messages.Create(parameters);
```

Her wrapper method can therefore accept a `MessageCreateParams` and declare `Task<Message>` as its return type.